The platform on which a C# team uses Claude determines which NuGet package, namespace and client class it needs, since Anthropic's C# SDK ships its platform clients as separate packages. Vertex users import `Anthropic.Vertex` to get `AnthropicVertexClient`. On Foundry the import is `Anthropic.Foundry` and the class is `AnthropicFoundryClient`. Bedrock is served by `AnthropicBedrockMantleClient` in `Anthropic.Bedrock`, while the AWS entry is `AnthropicAwsClient` in `Anthropic.Aws`.

```csharp
// a project targeting Vertex, with the separate NuGet package installed
using Anthropic.Vertex;  // AnthropicVertexClient
```